An effective prompt for Claude, Anthropic's AI assistant, has three parts. First, it sets the stage, which means giving context. Second, it defines the task, which is the action that Claude should take. Third, it specifies rules, which cover the format and style of the response. A request to draft an email, for example, would explain the situation, ask for the draft, and state the desired style.